**How to revise a Claude artifact**

Claude puts content into an artifact, a separate window beside the chat, when it is significant and self-contained (typically over 15 lines), stands on its own without the conversation's context, and is likely to be edited, reused, or consulted again. Several revision methods exist, and the right one depends on the change.

**Describe the change.** Ask Claude in the chat to modify the artifact.

**Make the change yourself.** An artifact made from a template can be edited directly: type in a doc, edit a slide, or move elements on a design canvas. It updates live as you work.

**Point at a passage.** In a doc or Markdown document:
1. Highlight the text to be changed.
2. Click "Edit with Claude."
3. Type your request.

Claude edits where you marked, which saves you from describing the location.

**Review several files at once.** Suppose Claude has drafted a skill or plugin across multiple Markdown files. Read through them and leave edit requests in as many as you like before submitting. Each request joins your next message, and the file list counts how many are waiting in each file. Once you send the message, Claude handles the entire batch in a single pass.

**Explore a different direction.** Go back to an earlier message and edit it. This produces another version of the chat that has its own artifacts, so the work from the first direction is preserved while you test the second. A highlight suits a paragraph that needs rewording, and an edited earlier message suits a draft you want to rethink from that point in the conversation.